The Claude for Government documentation covers setting up and managing an agency's deployment of Claude for Government. It is the place to learn more about both tasks. Contacting Anthropic Support is explained separately in the Claude Help Center, and that prioritized support path is available only to Claude for Government Desktop Org Admins and Tenant Admins.